The Elfcare plugin for Claude works with a user's published health results. Its marketplace listing names five things those results include: the doctor summary, biomarkers, imaging results, body composition data, and trends over time. Once the Elfcare account is connected, the user can ask Claude about any of these. The access is read-only and depends on the user giving consent.